# Troubleshooting: `Autocompact is thrashing` in Claude Code

**Symptom.** Claude Code stops and shows `Autocompact is thrashing: the context refilled to the limit...`.

**Meaning.** Compaction summarizes the conversation to reduce the size of the context. This error doesn't report a failed compaction. Automatic compaction worked, but the context filled back up to the limit right away, and it did so several times in a row. A large file or a large tool output is one cause.

**Recovery steps.**

1. Have Claude read the oversized file in pieces, such as one line range or one function.
2. Compact with a focus that leaves out the bulky output: `/compact keep only the plan and the diff`.
3. Hand the large-file work to a subagent, which runs in a separate context window.
4. Type `/autocompact` at the prompt. If the reply reads `auto (400k tokens)`, run `/autocompact 1M`, which raises the auto-compact window to 1M, and send your prompt again.
5. Use `/clear` when you have no further need for the earlier conversation.

**If it returns after `/clear`.** Run `/context` and weigh the `Messages` row against the rows listed above it.

| What `/context` shows | Diagnosis | Action |
| :- | :- | :- |
| `Messages` is the largest row | A file or tool output in the new conversation is refilling the window | Repeat steps 1 to 3 |
| The other rows add up to more | What loads at session start leaves too little working room | Trim what loads at startup |